A transcript produced while an agent runs tasks in Claude Managed Agents stays stored until you delete it, so deletion is the action that ends its retention. The resource behind this behavior is the session, served through the `/v1/sessions` endpoint. Managed Agents, which is in beta, treats each session as a stateful resource, meaning one that keeps its state, including the transcript.